**sObject CRUD in the Salesforce REST API**

The sObject CRUD endpoints create, read, update and delete single Salesforce records, where `{type}` is an object such as `Account` or `Contact`. The API reference in the `salesforce-api` skill of Anthropic's claude-tag-plugins repository lists them as follows:

```
POST   /sobjects/{type}         body: field map; response: {id, success, errors}
GET    /sobjects/{type}/{id}    param: fields (comma-separated; omit for all)
PATCH  /sobjects/{type}/{id}    204 No Content
DELETE /sobjects/{type}/{id}    204
```

The `DELETE` call is a soft delete: the record moves to the recycle bin, where it stays for about 15 days.